A team that wants to run agent sessions on a partner-operated cloud platform has one choice for Claude Managed Agents: Amazon Bedrock. No other partner-operated platform offers the product. The billing relationship differs there as well, since the charges for sessions come from AWS. Anthropic's own token and session runtime rates for Claude Managed Agents aren't what an Amazon Bedrock customer pays.